Say you want Claude Code's Bash commands sandboxed with most prompts skipped, `docker compose` left outside the sandbox, two more paths writable, your PostgreSQL password file hidden, and GitHub and npm allowed in advance. Those goals map to `enabled`, `autoAllowBashIfSandboxed`, `excludedCommands`, `filesystem.allowWrite`, `filesystem.denyRead`, and `network.allowedDomains`, all inside the `sandbox` key of `settings.json`:

```json
{
  "sandbox": {
    "enabled": true,
    "autoAllowBashIfSandboxed": true,
    "excludedCommands": ["docker compose *"],
    "filesystem": {
      "allowWrite": ["/tmp/build", "~/.kube"],
      "denyRead": ["~/.pgpass"]
    },
    "network": {
      "allowedDomains": ["github.com", "*.npmjs.org"]
    }
  }
}
```